**"Add to home screen" for custom Claude for Android widgets**

"Add to home screen" is the button that places a custom widget from a Claude for Android chat onto the device. On the widget's card in the chat, tap "Allow" if it asks, pick a size, tap "Add to home screen," and confirm when the home screen asks. The alternative starts outside the app: touch and hold the home screen, tap "Widgets," find Claude, add Widget in the size wanted, and choose the widget from the list. Custom widgets (beta on Pro, Max, and Ultra) work in the default home app and aren't made for the lock screen.